**Where payment happens for the commerce-agents shopping agent**

Placing an order and moving money fall outside the backend interface of the reference shopping agent in anthropics/commerce-agents: none of the methods on `StorefrontBackend` does either one. The interface only identifies the place where the customer pays. That place is a hosted checkout URL, or a separate URL for each seller, and displaying it is the job of the host. The method that supplies this location is `checkout_handoff`.